**Troubleshooting: a Linked billing approval didn't produce a working connection**

These entries cover the approval page for Linked billing, the beta Claude Platform OAuth feature through which a customer's Claude organization pays for an app's usage.

**The app received `access_denied` and the person says they saw nothing to select.**
The person probably has neither the Admin nor the Billing role in any Claude organization that is eligible to link. The page then has no organization to present, and returning to the app delivers `access_denied`. Someone with one of those roles in an eligible organization has to approve.

**The app received `access_denied` and the person did see the screens.**
Ask whether they clicked **Cancel**. Cancelling creates no connection, and the app gets `access_denied` once the browser returns. The error has further causes beyond these two.

**The expected work organization is missing.**
The page on `auth.claude.com` relies on the Claude account currently signed in to the browser and offers organizations from that account alone. A personal account may be active in place of the work one. The page names the signed-in account and has a way to switch. The app can't fix this from its side, since neither `prompt=select_account` nor `login_hint`, both OpenID Connect parameters, affects which account is used. A prompt to sign in again can also appear for someone already signed in.

**Requests fail with `user_profile_not_billable` after the customer created a new organization.**
An account with no Claude Platform organization is offered **Set up Claude Platform**, which opens the Claude Console to create one and then resumes approval. Requests billed to the new organization fail with this error until its billing is set up.